**Q: My script treats any non-null Claude Tag channel setting as an override made on that channel. That's a safe test, isn't it?**

No, use `sources` for that. Get Slack Channel in the Claude Tag beta API (`GET /v1/organizations/claude_tag/slack_channels/{id}`) returns `sources` next to `settings`, and it names the settings level that each value comes from, whether or not you send `include_inherited`. The null test breaks with `include_inherited=true`, because `settings` then holds what applies in the channel, so a non-null value may have been inherited from a level above. Tell the channel's own value from an inherited one by its source. In that mode, a value that no settings level sets has the source `default`.